Legacy artifacts in Claude are artifacts made in a chat before September 16, 2026. They don't appear in the list of artifact links in a Claude data export, and deleted artifacts are omitted from that list as well. A legacy artifact's text is usually found in the chat it was made in. The link-list format is still rolling out, so an export may include artifacts' contents until the change reaches the user.